`settings.guest_policy` says what Claude does in a Claude Tag Slack channel while a Slack guest is in it. In the `anthropic_beta_claude_tag_slack_channel` data source of the Anthropic Terraform provider (public beta), it is a read-only set of nested attributes with three options: `allow`, `channel_only` and `restrict`. The nearest settings level that sets the policy decides.

```hcl
output "guest_policy" {
  value = data.anthropic_beta_claude_tag_slack_channel.example.settings.guest_policy
}
```